Grafana (self-hosted), a plugin for Claude Code, runs the official `grafana/mcp-grafana` Docker image to provide the Grafana MCP server. Its listing in the Claude marketplace shows an included component called Grafana, labeled "Runs on your computer". The server part of the plugin therefore executes locally, in Docker, on the user's own machine.